`/employment-legal:leave-tracker` is the command that runs the `leave-tracker` skill in Anthropic's employment-legal plugin. It accepts no arguments. The skill draws its data from a connected HRIS (human resources information system) or from a file named `leave-register.yaml`, as its argument hint states:

```
argument-hint: "[no arguments — works from HRIS or leave-register.yaml]"
```

An attorney therefore types the command on its own to check open employee leaves.